A sample script borrowed from a friend's company expects a secret key and points at Anthropic's own host. The borrower maintains a podcast-transcription service on Claude Platform on AWS, wants the same stream of organization events, and has no such key to paste in.

The script targets the Compliance API's Activity Feed, and it was written for an organization with a Compliance Access Key or an Admin API key, which calls `https://api.anthropic.com` with the key in `x-api-key`. Claude Platform on AWS organizations don't create either kind of key.

Two parts of the script change. Requests go to the Claude Platform on AWS base URL, and they authenticate with that platform's credentials. This holds for reading the Activity Feed (`GET /v1/compliance/activities`) and for calling the Safety Cases API. The script keeps sending the `anthropic-version` header, which every `/v1/compliance/*` endpoint takes.